Step 1 of the worker-classification skill in Anthropic's employment-legal plugin is information gathering about a proposed worker engagement. It tells Claude to put all the intake questions in a single block and adds: "Do not drip questions one at a time." Claude is to explain briefly why it is asking, on the skill's reasoning that attorneys answer better when they understand what a question is testing. Claude then waits for responses before proceeding. Any question the attorney can't answer is noted as a gap, since gaps affect the analysis.